A warranty specialist at an appliance maker spends his days on claims too tangled for the company's automated replies. His work sits between a customer's first message and the final outcome, which is the stretch Zendesk's Claude-powered custom agents target. Other examples are exceptions to a return policy and detailed billing questions. Zendesk already helped companies automate a large share of customer requests with AI, but this part stayed manual. Smaller companies handled it with people, one request at a time. Larger ones with AI teams built one-off automations, which took a lot of engineering time and covered only the easiest cases. "Every customer is so unique to what they do," said Abhinay Kathuria, Director of AI/ML at Zendesk. Custom agents let each Zendesk customer create agents for its own version of this work.